**Q: What do I have to write to define a hook in the Claude Agent SDK, and who calls it?**

You supply three pieces: an event that says when the hook runs, an optional matcher that filters on the event's target, and a callback function holding your code. The SDK does the calling. When an agent event matches a hook you registered, the Claude Agent SDK calls your callback function and applies what it returns.

This Python registration shows all three pieces:

```python
from claude_agent_sdk import ClaudeAgentOptions, HookMatcher

async def my_hook(input_data, tool_use_id, context):
    return {}  # no decision, normal permissions apply

options = ClaudeAgentOptions(
    hooks={"PreToolUse": [HookMatcher(matcher="Write|Edit", hooks=[my_hook])]}
)
```

Here `PreToolUse` is the event, `"Write|Edit"` is the matcher, and `my_hook` is the callback.